`unsupported_charset` is a `400` error code from the Claude Enterprise Plugins API that can occur on an upload or on a `validate_archive` request. It means the request's `Content-Type` header names a charset other than UTF-8, ISO-8859-1, or US-ASCII. To resolve it, resend the request with no charset in the header, or with one of those three charsets.